# Troubleshooting: a reverted PR Steward fix came back

**Symptom.** PR Steward, the agent that pushes fixes to GitHub pull requests, made a change that you didn't want. You reverted it, and the same change appeared on the branch again.

**Cause.** PR Steward can make the same fix again after a revert. Undoing its work takes two steps in a fixed order: stop first, revert second.

**Fix.**

1. Stop PR Steward on that pull request. Either remove the `claude-pr-steward-watching` label or post this top-level comment, with no other text in it:

   ```text
   @claude stop
   ```

2. After a stop command, check that it took effect. PR Steward removes its labels and confirms in a comment.
3. Revert the commits by `Claude <noreply@anthropic.com>` that you want to undo.

PR Steward stays stopped when you push or comment later, so pushing the revert doesn't bring it back. When you want its help again, comment `@claude steward` or add the `claude-pr-steward-watching` label again.

**If the stop comment has no effect.** Stopping PR Steward with a comment requires write access to the repository. Removing the label is open to any person GitHub allows to remove labels. Restarting needs write access by either route, comment or label. Also check that `@claude stop` was the whole comment and that the pull request is open.

**If you want less of PR Steward everywhere.** The label and the comment affect one pull request. To turn PR Steward off or limit it on every pull request that you open, change your PR Steward settings in **Settings > Code** on claude.ai.